A genealogy site captions thousands of scanned family letters with Claude, and its PHP worker pauses for a fixed interval between calls because nobody knows how close it is to the rate limit. The developer considered sending a separate throwaway request just to check.

No extra request is needed. In the Claude API PHP SDK, a call made through `->raw` returns the HTTP response, which carries the rate-limit headers and the result together. `getHeaderLine()` reads a header by name, and `parse()` produces the normal message:

```php
$response = $client->messages->raw->create([
    'model' => 'claude-opus-5-6',
    'maxTokens' => 1024,
    'messages' => [['role' => 'user', 'content' => 'Caption this letter: ...']],
]);

$remaining = $response->getHeaderLine('anthropic-ratelimit-requests-remaining');
$reset = $response->getHeaderLine('anthropic-ratelimit-tokens-reset');
$message = $response->parse();
```

The worker saves the caption from `$message` and can base its pacing on the two header values.